**I've been treating stop reasons as an advanced edge case I can skip with the Claude API. My reviewer disagrees. Who's right?**

Your reviewer. A stop reason, the indication of why Claude stopped generating a response, counts as a core pattern of working with the Claude Messages API. It sits in the same basic set as system prompts and multi-turn conversations, and these are patterns used in every Claude integration.

Anthropic's "Using the Messages API" guide teaches all three together, along with other core patterns, and it's the recommended next step directly after a first successful API call. So stop reasons come early in the learning order, ahead of browsing the wider Claude capabilities such as tools, context management and structured outputs in the Features overview.